Fully qualified tool names protect an Agent Skill, a set of instructions Claude reads from `SKILL.md`, against "tool not found" errors. A name is fully qualified when the MCP (Model Context Protocol) server name comes before the tool name, as in `GitHub:create_issue`. If the Skill says only `create_issue`, Claude might fail to locate the tool. That failure is a possibility and not a certainty, and it matters especially when multiple MCP servers are available.